**So annoying: I told my Claude Agent SDK agent not to save files in plan mode, and it wrote the plan with the Write tool anyway. Can I still get the text in my Python code?**

You can. An agent under `permission_mode="plan"` (plan only, no execution) may save despite prompt instructions, but the Write tool call appears in the message stream. Watch for it and extract the `content` parameter being written. The Claude Cookbook chief of staff notebook, configured with `claude-opus-5-5`, runs this check on each block of `msg.content`, appending to a list:

```python
if hasattr(block, "type") and block.type == "tool_use":
    if hasattr(block, "name") and block.name == "Write":
        if hasattr(block, "input") and isinstance(block.input, dict):
            if "content" in block.input:
                write_tool_content.append(block.input["content"])
```

The notebook uses these captures only when the streamed response text yields no plan.